Asking what Wright & Miller says about Rule 11, or what the California Evidence Code says about hearsay, is a request to summarize a single treatise or statute by itself. Requests of that type, covering regulations as well, are outside the intended use of Westlaw Deep Research as delivered through Claude. Pulling up one document's full text is excluded too. Both appear on the "When Not to Use" list of the CoCounsel Legal plugin.